A saved portfolio may omit some of a household's accounts or positions, so analytics based on it have to be reconciled to the household total. The prep document does this with a "figures computed on" note listing everything left out, and repeats the caveat on the stress test. Before any analysis Claude reads the chosen portfolio back by id, and it never enters current positions into it, since that would overwrite a point-in-time record. Results are attributed to the portfolio and its date, with its name shown in Portfolio Review. These steps belong to `/pre-meeting` in Anthropic's Claude for Financial Advisors plugin.